One client of a software consultancy buys everything through AWS, another through Google Cloud, and a third has no preference. All three run fitness clubs and want the same class-scheduling agent. The lead developer needs to know where it can run and how mature the feature is.

Claude Managed Agents is a beta feature that uses the beta header `managed-agents-2026-04-01`. It is available in beta on four platforms:

- Claude API
- Amazon Bedrock
- Claude Platform on AWS
- Claude Models on Google Cloud (Anthropic managed)

The AWS client has two options, the Google Cloud client has one, and the third can use the Claude API. The status is beta on every one of them. Supported models include `claude-opus-5-6`, `claude-sonnet-5-6` and `claude-haiku-5-5`.